Maria runs developer tooling at a logistics firm on a Claude Enterprise plan. Her team's plugins reach employees through an organization plugin marketplace, a curated catalog that Claude syncs from a GitHub repository. One plugin is obsolete, and she wants it out of everyone's catalog.

For a marketplace synced from GitHub or GitLab, removal starts in the repository. Maria deletes the plugin's entry from `marketplace.json` and pushes that change. She then triggers a sync: for her GitHub marketplace, she opens Organization settings > Plugins & skills, clicks the "Marketplaces" tab, finds the marketplace and clicks "Update."

One case behaves differently. When the plugin being removed is the marketplace's only plugin, the sync removes nothing. Maria's marketplace holds a dozen plugins, so deleting the entry and syncing is enough.